Two friends who build iPhone apps at different companies compare notes, because neither gets a live device view in Claude Code Desktop. Both have current software and working simulators. Rafael is in an Enterprise organization that has a HIPAA configuration enabled. Ingrid uses Claude through a third-party provider.

The feature they're looking for is the iOS Simulator pane, in public beta on macOS, and it isn't available in either case. It's offered on Pro, Max, Ultra, Team, and Enterprise plans with two exclusions:

- Enterprise organizations that have a HIPAA configuration enabled
- Anyone using a third-party provider

Being on an Enterprise plan isn't the obstacle for Rafael; the HIPAA configuration is. When the pane won't open, these two conditions belong on the checklist alongside Xcode, organization policy, and the app version.